Four decisions shape a Zoom integration, and they come in a set order. The product path is chosen first, from options such as `REST`, `Meeting SDK`, `Video SDK`, `Apps SDK`, `Phone` and `Contact Center`. Next the auth flow and its required scopes are mapped. Third comes the event model, either `webhooks` or `websockets`, together with correlation IDs. Last, the deployment model and operational monitoring requirements are validated. This sequence is the lifecycle order in the General Skill 5-Minute Preflight Runbook of the partner-built Zoom plugin for Claude, in the anthropics/knowledge-work-plugins repository.